A platform lead at a logistics company has a working prototype built on Claude and now has to move it into everyday use. She would like to hear from people who have already done this with real customers, and she wants advice that her team can act on.

Anthropic publishes a series for that purpose, called Notes from the Field. It sits in Claude Resources on claude.com, at https://claude.com/resources/collections/notes-from-the-field. In it, Anthropic's forward deployed engineers share best practices from real customer deployments. It suits her because each post takes what those engineers learned while getting Claude into production and turns it into steps that a reader's own team can follow.

She can begin with the piece marked "Start here", titled "How Anthropic's engineers turn ideas into AI agents". It covers the process for taking agents through use case intake, design, evals and sign-off, and into production in large enterprises.